# Troubleshooting: cost control in a Managed Agents orchestrator team

These entries apply to Managed Agents (beta `managed-agents-2026-04-01`) with the `multiagent_20261001` type and the Python SDK. The setup is an orchestrator on a frontier model such as `claude-fable-5-1` that delegates to a cheaper listed worker such as `claude-sonnet-5-5`.

## Work is not guaranteed to reach the cheap worker

Check whether the defaults are still active. Inline agents, which the orchestrator defines on its own, and workflow runs are both enabled unless turned off, and inline agents would run on the orchestrator's model. In the agent's `multiagent` block, set `subagents.inline_agents` to `{"type": "disabled"}` and `workflows` to `{"type": "disabled"}`. All delegated tasks then go to the worker you listed.

## The number of workers has no fixed ceiling

The orchestrator decides how many workers to spawn, so fan-out follows the data. To observe it, stream the session's events. That stream is the orchestrator's primary thread and condenses the whole run: each `session.thread_created` marks a spawned worker, each `agent.thread_message_sent` a sub-question handed over, and each `agent.thread_message_received` a set of findings coming back. To bound it, attach a budget when creating the session, where `orchestrator` and `env` are the existing agent and environment:

```python
session = client.beta.sessions.create(
    agent=orchestrator.id,
    environment_id=env.id,
    budget={"type": "limit", "max_list_cost": {"currency": "USD", "amount": "1000"}},
    betas=["managed-agents-2026-04-01"],
)
```

## The session paused at its cap

A pause is how the guardrail works. The budget is enforced against the list cost of the entire team, summed over every thread, and the session pauses there instead of running up the bill. The cap can be raised afterward. Verify the units as well: `amount` is a string of cents, so `"1000"` means $10. In the Claude Cookbook's national-parks research example, $10 is generous enough that a normal run never reaches it.